**Defining types for advisor results in my app. Is a successful result one shape or several?**

Two, and `content.type` on the `advisor_tool_result` block tells them apart. The Messages API advisor tool (beta header `advisor-tool-2026-03-01`) returns either `advisor_result`, with readable advice in `text`, or `advisor_redacted_result`, with encrypted advice in `encrypted_content`. The `content` objects look like this:

```json
{"type": "advisor_result", "text": "Use a channel-based coordination pattern..."}
```

```json
{"type": "advisor_redacted_result", "encrypted_content": "EqQBCkYIBRgCIiQ5ZjE0N2M2OC0yYWIxLTRkZTktYjA3ZC1hZTUyMzkxYjhkMmU..."}
```

The advisor model determines which one arrives. For instance, `claude-opus-4-8` produces the plaintext shape and `claude-opus-5-6` produces the encrypted one. Failed calls use a separate type, `advisor_tool_result_error`.